A founder sells a meeting-notes app and has been reselling Claude usage through her own invoices. An enterprise buyer objects: it already pays Anthropic directly and wants this usage charged to its own account, at the rates it has there.

Linked billing, a beta feature on the Claude API, does that. After the buyer links its Claude organization to the app, the app's back end marks the requests that the buyer pays for. Anthropic bills those marked requests to the buyer's organization and not to the founder's, and it applies the buyer's own rates. For the buyer's questions about charges, she can point to the Linked Billing Beta Terms at https://www.anthropic.com/legal/linked-billing-terms, which set out how customers are charged.